Claude Cowork is Anthropic's product surface for agentic knowledge work, meaning work in which the user describes an outcome and Claude plans and carries out the steps. It serves knowledge workers in the way Claude Code serves developers as their agentic harness. Cowork runs on the desktop and reaches work in three kinds of places: local files and folders, connected cloud apps such as Slack and Google Drive, and the browser via Claude in Chrome.